Changing the credential order of the `ant` CLI means editing three places together. The order in `getDefaultRequestOptions` has to be matched by `warnIfMultipleAuthSources` and by `credWinner` in `authStatus`. When a pull request alters the first and leaves the other two without the same change, the reviewer reports it as Important. That instruction is one of the repository-specific items in REVIEW.md of anthropics/anthropic-cli.